Three special results can come back from a shell command in Anthropic's orchestration mode example, a multiagent loop built with the Claude API's Python SDK and `claude-opus-5-6`. Output that begins with `(exit code N)` means the command exited nonzero, and the error flag is true. The message `command timed out after 60s` means the timeout expired, which also counts as an error. The placeholder `(no output)` stands in when the command printed nothing. All three come from the function that returns the text and the error flag together:

```python
def run_bash(command: str) -> tuple[str, bool]:
    """Run a shell command and return (output, is_error). No sandbox: example code only."""
```